The permissions of the connected Salesflare user set the limit on what Claude can do with a team's customer relationship management (CRM) data in Salesflare. Within those permissions, the data can be read and it can also be written, so the access is not read-only. This condition is stated in the Claude marketplace listing for the Salesflare connector, which links Claude to the Salesflare CRM.